The in-chat views of Claude's interactive connectors, the live apps that connectors render in a conversation, are secured in several ways. They run in sandboxed iframes with strict Content Security Policies. All communication between the interface and Claude uses auditable JSON-RPC messaging. Servers must predeclare which external domains they need, and the host can review HTML content before rendering it.